Knitting patterns are unforgiving, and the maker of a pattern-explainer app knows that one garbled instruction can ruin a sleeve. On learning that Claude's writing is marked as AI-generated, she considers adding a second proofreading pass to catch any awkward phrasing or shifted meaning that the marking might cause.

The marking gives her no reason to build it. Anthropic's text watermark is carried by the text that supported Claude models generate, and it does not change the meaning, quality, or readability of that text. No tokens or hidden characters are added either, so the explanation a knitter reads has nothing extra inserted by the watermark. Her requests and response handling can stay as they are on its account. To confirm that her model and platform are covered, she can check the support article "How Claude marks AI-generated content" on support.claude.com.